**Design note: setting up Claude for a sales team**

*Goal.* A sales team wants Claude's help preparing account summaries from information the team already keeps in Slack, Notion, and Google Workspace.

*Data access.* The team will use connectors, the Claude feature that links Claude to outside tools so that it can work with a user's actual data. Google Workspace, Slack, and Notion are all among the tools that connectors cover, along with many more. Browsing and connecting tools happens in the Connector Directory.

*Finding internal information.* For questions that span the company's knowledge, the team will use Enterprise Search. It supplies a dedicated project whose purpose is searching across the organization's knowledge sources.

*Repeatable workflow.* The team writes account summaries the same way each time, which suits a skill. A skill is an instruction package that teaches Claude a specialized workflow. Claude includes built-in skills for document creation, and users can create custom skills of their own, so the team will write a custom skill describing its summary workflow.

*Human role.* Claude is designed as a collaborator, not a replacement. Account owners bring what they know about each customer, explain the situation, and apply their own judgment to each summary, because expertise, context, and judgment from the user produce the best results.

*Reuse.* Claude applies to marketing, finance, HR, legal, and research roles as well as sales, so other departments can consider the same combination of connectors, Enterprise Search, and skills for their own work.